"What If the Stress-Tester Built This" is a plugin listed in the Claude marketplace on claude.com. Its author is Lex from SigmaStudioz. The listing sums up the plugin's job as "Run the worst day before trusting a plan," meaning that a plan is put through its worst day first and trusted only afterward.